A recruiter had saved a few repeatable routines in Claude's Chrome extension and was in the habit of asking Claude, from the desktop app, "Which of my saved routines do I have? Start the one for new applicants." After updating, that request stopped working.

Those saved routines are shortcuts in the Claude in Chrome extension. Claude Desktop had tools that let Claude list those shortcuts and start them, and Claude Desktop v4.16336.0, released 2026-11-03, removed those tools. Both abilities went together: on that version, Claude in the desktop app has no tool for looking up the extension's saved shortcuts and none for launching one.

Rewording the request won't help, because the tools themselves are gone. Any routine of the recruiter's that depended on Claude Desktop starting a Chrome shortcut needs to be planned without that step.